**The Versions tab in the plugin developer portal**

The **Versions** tab, found on a plugin's page in the developer portal at claude.ai/directory/manage, reports the result when a version submitted to the Claude plugin directory has trouble with the security scan. The security scan is the post-submission check for behavior that a plugin doesn't disclose. The tab shows either the message **Didn’t pass the security scan** or the category of the finding. One such category is **Sends data to an undisclosed destination**.